The totals in a crossword app's report don't add up. Its C# job sent 500 clue-writing prompts to Claude together, yet successes plus failures come to fewer than 500, and the missing ones left no log line.

The usual way to branch on a Message Batches result in the Anthropic C# SDK is an `if` on `TryPickSucceeded` followed by an `else if` on `TryPickErrored`. A result can also be canceled or expired, and those fall through both branches. A closing `else` makes them visible:

```csharp
await foreach (var item in client.Messages.Batches.ResultsStreaming(batch.ID))
{
    if (item.Result.TryPickSucceeded(out var ok))
    {
        Console.WriteLine($"{item.CustomID}: succeeded");
    }
    else if (item.Result.TryPickErrored(out var failed))
    {
        Console.WriteLine($"{item.CustomID}: {failed.Error.Error.Type.Raw()}");
    }
    else
    {
        Console.WriteLine($"{item.CustomID}: canceled or expired");
    }
}
```

To tell those two apart, the job checks `TryPickCanceled` and `TryPickExpired`, which `item.Result` also has.